While debugging her home-automation server, Grace becomes convinced that the Model Context Protocol (MCP) should handle live client-server exchanges differently. Since she published the server through the official MCP Registry, she plans to raise the idea at the registry team's weekly session. That group cannot act on it. Any runtime-related aspect of the MCP protocol specification is out of scope for the MCP Registry Working Group; those aspects are owned by the Core Maintainers and other working groups. The Registry Working Group handles matters such as the hosted registry service, the registry API specification, the `server.json` schema, and publishing and trust. Grace should take her protocol idea to the Core Maintainers or the relevant working group, and save the registry meeting for catalog topics.